During a swim meet, the results assistant marked two heats as finished when only one was. Its notes had `Result: pending` on lines 3 and 8, and the handler swapped out both. The assistant uses `claude-opus-5-6` with the Claude API's memory tool, where the application performs each requested edit.

A `str_replace` should go ahead only when `old_str` matches exactly once. With several matches, leave the file as it is and list the lines:

```text
No replacement was performed. Multiple occurrences of old_str `Result: pending` in lines: {line_numbers}. Please ensure it is unique
```

Here `{line_numbers}` would cover 3 and 8. When the text is not present verbatim, say because the request had a lowercase `result`, a different message is recommended:

```text
No replacement was performed, old_str `result: pending` did not appear verbatim in /memories/heats.txt.
```

Either message goes in the `tool_result` content with `is_error` set to `true`.